While designing a Windows kiosk for a conference venue, a .NET developer asks where her screens and booking rules belong, and how the native video library gets into the process. The Zoom plugin in Anthropic's knowledge-work-plugins repository answers both questions in its guide "SDK Wrappers and GUI Integration."

In the guide's Windows architecture, the C# application layer (WPF, WinForms or .NET) holds the UI controls and the business logic. It works through the managed `ZOOM_SDK_DOTNET_WRAP` namespace. At the other end, the native Zoom SDK (`videosdk.dll` or `sdk.dll`) is loaded dynamically via `sdk_dll_path`. A C++/CLI wrapper, `zoom_sdk_dotnet_wrap.dll`, sits between the two, because the native Zoom SDKs are written in C++.

Her kiosk screens and booking rules therefore go in the C# project, which uses `ZOOM_SDK_DOTNET_WRAP`, and the native SDK is loaded by way of `sdk_dll_path`.